**Sorting exercise: which records stay on Azure for Claude in Microsoft Foundry?**

Take a Claude deployment in Microsoft Foundry that uses the Hosted on Azure option. That option supports both the Global Standard and the US Data Zone Standard deployment types, and it is the only one that offers the latter, since Hosted on Anthropic is limited to Global Standard. For each item below, decide whether it is handled on Azure infrastructure or on Anthropic's systems outside Azure.

1. A prompt being processed.
2. The completion generated for it.
3. Content that Anthropic's safety systems flagged for review.
4. The score a safety classifier produced.
5. An identifier.
6. A usage or billing record.

**Answers**

Items 1 and 2 are processed on Azure infrastructure, and Anthropic does the processing, because Hosted on Azure remains an Anthropic-operated service. Item 3 is retained content: it is stored on Azure, and the reviewer is Anthropic. Items 4, 5 and 6 are operational data, meaning data that holds no prompts or completions, and they are stored on Anthropic's systems outside Azure.

Items 3 and 4 are the pair most easily confused. Both come from safety systems, yet the flagged content stays on Azure while the score, which contains no prompt or completion text, does not.

**What the exercise does not settle**

Location is separate from terms. Anthropic acts as an independent processor for Microsoft, provides its safety and data commitments, and applies its data use terms (https://www.anthropic.com/legal) to customers on Foundry. Anyone with data retention or HIPAA requirements should review data handling on Claude in Microsoft Foundry before sending data.